**`predefined_agents` inside `multiagent_20261001`: pinning and self-delegation**

`predefined_agents` appears under both `subagents.enabled` and `workflows.enabled` in an agent's `multiagent` argument (Anthropic Terraform provider). An entry shaped `{ agent = { id = ..., version = ... } }` names an agent and determines which of its versions runs; a literal `version` pins the entry to that version. A `{ self = {} }` entry lets the agent delegate to copies of itself.

```hcl
multiagent = {
  multiagent_20261001 = {
    subagents = {
      enabled = {
        predefined_agents = [
          { agent = { id = anthropic_beta_agent.researcher.id, version = 3 } },
          { self = {} },
        ]
      }
    }
  }
}
```